Little is needed to run Claude's tool calls yourself in Go. Anthropic's sample imports four standard packages and one SDK package. Ahead of the loop it prepares a client, a tool list and the opening question, `anthropic.NewUserMessage(anthropic.NewTextBlock("What is 2 + 3?"))`. Inside the loop it sends `Model: "claude-opus-5-6"`, `MaxTokens: 16000`, the current `Messages` and the `Tools` on each pass through `client.Messages.New`. The SDK package is `github.com/anthropics/anthropic-sdk-go/v2`.

```go
import (
    "context"
    "encoding/json"
    "fmt"
    "log"

    "github.com/anthropics/anthropic-sdk-go/v2"
)
```